# Before and after: fixing the workflow line in a system prompt

An archive-indexing agent on Claude Managed Agents (beta) was switched to the `multiagent_20261001` type, and the request did not mention `workflows`. On a switch to this type, as on creation, leaving the key out means dynamic workflows are enabled. The agent could therefore start workflow runs, which handle work with many pieces better than a roster of subagents does, and its prompt needed to catch up.

**Draft 1**

```
You index scanned letters for the town archive.
```

Nothing here mentions runs. The `workflows` setting and the `system` prompt do different jobs: one gives the agent the ability, and the other says when to use it. Workflows should not be on while that second piece is missing.

**Draft 2**

```
You index scanned letters for the town archive.
Always start a workflow run.
```

The line exists now, but it has no condition. A request to index two letters would fall under it just as a request for a whole collection would. Each agent taking part in a run consumes tokens, so runs should be kept for tasks that require them.

**Draft 3**

```
You index scanned letters for the town archive.
Start a workflow run when a request covers hundreds of letters.
Handle smaller requests without a run.
```

This version names the case that justifies a run and says what to do otherwise.

Should the archive decide against runs altogether, the change belongs in the configuration: send `workflows: {"type": "disabled"}`. Prompt edits after that point can leave `workflows` out of the update, because omission on a later update keeps disabled workflows off. The same omission that enabled them during the type switch changes nothing in that situation.